**Q: Judge scores on a plan only go so far. Did CodeRabbit tie its plan evals to downstream code, and did it control for the planning step?**

It did both. Plans from CodeRabbit's Claude-based planning system eventually produce code, so the team's eval harness could also measure that result. It checked whether the generated code worked, whether it contained extra scope, and how many tokens it took to get there. As a control, the team ran the same task with and without the planning step, which gave it a way to isolate the value of planning itself. Anthropic reported these methods in its May 27, 2026 article on CodeRabbit.